Tool permissions in Claude's connector settings control which tools of a remote MCP (Model Context Protocol) server Claude is allowed to use. To configure them, open the Connectors settings and click the connected server. There a user can enable or disable specific tools, set usage limits and configure other security parameters. These permissions ensure that Claude only performs actions the user has explicitly authorized.